The Qlane connector, according to its Claude marketplace listing, can be used from a conversation to prepare a repository for testing. A user sets up testing for the repository there and can also check that the app starts. Qlane is a connector that runs an app and tests it in a real browser.